On an embedded image block, `"oversized_image": "error"` is honored by `messages/count_tokens`, the Claude API endpoint that counts input tokens before a message is sent. The endpoint treats the setting exactly as the Messages API does. If the Messages API would reject the image block carrying this setting, the counting request rejects it too, so the developer sees the refusal at count time rather than receiving a token total.